**Why a pinned model's row shows an ARN instead of a name**

A long raw string in Claude Code's `/model` picker means the ID pinned on a third-party provider wasn't recognized. Application inference profile ARNs and model versions unknown to Claude Code both produce this by default. Exact IDs of known models behave differently, with or without the `[1m]` suffix: pinning `us.anthropic.claude-sonnet-4-5-20250929-v1:0` yields a row labeled `Sonnet 4.5`, with the ID moved into the default description. Outside Microsoft Foundry, an unrecognized ID gains the model's name once a `modelOverrides` entry maps a model to it.